**Adding an AI coding tool through the Windows package manager**

Samuel administers Windows workstations for an architecture firm with two in-house developers. He installs software from the command line with WinGet and keeps a monthly maintenance checklist. He wants the developers' AI coding assistant handled the same way.

Claude Code is available through WinGet under the ID `Anthropic.ClaudeCode`:

```powershell
winget install Anthropic.ClaudeCode
```

There is one consequence for his checklist. WinGet installations of Claude Code do not auto-update, so the upgrade has to be run periodically to get the latest features and security fixes:

```powershell
winget upgrade Anthropic.ClaudeCode
```

After installing, `claude --version` confirms the result by printing a version number followed by `(Claude Code)`. The native install is the recommended method, and it does update automatically in the background.